# Troubleshooting Tool Changes in a Running Claude Conversation

These entries apply to Claude API conversations on Claude Fable 5.2, a model with preserved thinking, where each `thinking` block is checked against the `system` prompt, `tools` and messages that preceded it.

**A 400 arrives and every tool is deferred.** Setting `defer_loading: true` on all tools can produce a 400. Any conversation that may use tools should include one or more non-deferred tools from its first request.

**A tool change is rejected after a paused turn.** The `role: "system"` message that holds a tool-change block, such as `tool_addition`, has to come after a user message, for example the `tool_result` turn. Directly after a paused assistant turn ending in a server-tool result, the API accepts a text-only system message but answers a tool change with a 400. Resume the paused turn first and send the change afterwards.

**It is unclear which messages need a beta.** On Claude Fable 5.2, a plain mid-conversation system message needs none. The `tool_addition` and `tool_removal` blocks use `mid-conversation-tool-changes-2026-07-01`, and `clear_at` (a turn-scoped system message) uses `mid-conversation-system-clear-at-2026-08-21`.

**A tool was called before it was ready.** Check whether the tool search tool is in the request, because search can find and call deferred tools. In that setup an unavailable tool stays out of `tools` entirely, and it is appended with `defer_loading: true` plus a `tool_addition` block on the turn it becomes available.

**Reasoning was lost after a provider went away.** Look for code that deleted the provider's tools from `tools`. The definitions should remain in the array, with the withdrawal announced by a `tool_removal` block in an appended system message. If a call to the withdrawn tool still arrives, return an ordinary "not available" error.